**I thought cloud-managed keys only worked with DNS verification on the MCP Registry, and HTTP needed a local key file. Is that true?**

That's mistaken. `mcp-publisher login dns` and `mcp-publisher login http` accept the same four key options:

- A local Ed25519 key, passed with `--private-key`. This requires OpenSSL 3.0 or later.
- A local ECDSA P-384 key, passed with `--private-key` plus `--algorithm ecdsap384`.
- A Google KMS key through the `google-kms` subcommand. The documented setup creates an Ed25519 key.
- An Azure Key Vault key through the `azure-key-vault` subcommand. The documented setup creates an ECDSA P-384 key.

So `mcp-publisher login http google-kms` and `mcp-publisher login http azure-key-vault` are both valid. Choosing DNS or HTTP decides where the proof is published, as a TXT record or as the `/.well-known/mcp-registry-auth` file. The official MCP Registry is in preview.